**From disclosure to patent counsel: the later stages in sequence**

The invention-intake skill, found in the ip-legal plugin of Anthropic's claude-for-legal repository, moves an invention disclosure through six screens and into a memo. The sequence below follows the points where its guardrails apply.

**When novelty is being screened.** No prior-art search takes place inside the skill. Claude may run a web check on novelty, but it must state that this is context for the screen and not a prior-art search, and mark the finding `[web — verify]`. A WebSearch for "does this already exist" is only a credibility check.

**At Screen 5.** Detectability, meaning whether a competitor's infringement could be noticed, is flagged ahead of strategic value. An undetectable invention with high value as a patent usually has higher value as a trade secret, so the skill bars a PURSUE recommendation on it until the trade-secret alternative has been addressed.

**At Screen 6.** The analysis turns from doctrine to the company itself. Strategic value is judged by alignment with the patent strategy in the practice profile, the plugin's record of how the practice operates.

**When the memo is assembled.** A bottom line of PURSUE, INVESTIGATE or DECLINE comes first, with one plain-language sentence giving the reason. A table follows with a ✓, 🟡 or 🔴 verdict and one-line reasoning for novelty signals, obviousness flags, § 101 eligibility, public disclosure / bar dates, detectability and strategic value. Open questions that would change the answer come next, and a decision tree of next steps ends the memo.

**After the memo.** The attorney or agent responsible for patent prosecution decides what to file. The screen is triage that informs this person and is not a substitute for them.